Trucking companies each run a private copy of a fleet-maintenance assistant and pay for their own Claude calls. Its developer reaches Claude from Python, shell scripts and raw HTTP, and wants to know where a company's credential goes in each.

With Linked billing in Claude Platform OAuth (a Beta Service), the customer's OAuth access token replaces the operator service account's credential. The Anthropic Python SDK takes it as the client's authentication token:

```python
client = anthropic.Anthropic(auth_token=customer_access_token)

message = client.messages.create(
    model="claude-opus-5-6",
    max_tokens=1024,
    messages=[{"role": "user", "content": "List brake inspection steps"}],
)
```

For the `ant` CLI, set `ANTHROPIC_AUTH_TOKEN` to the token for the command. Over HTTP, send it as a bearer token in the `Authorization` header and leave out `x-api-key`. Wherever the token is used, unset `ANTHROPIC_API_KEY`, since some clients send the key instead and Anthropic can bill you.